Zooms are charts 2 to N of the time chart in the claude-tag-oncall charts reference. They cover at least the start-up and the single longest interval, number at most four, and otherwise go one per problem. Each zoom is one PNG with two panels on a shared x-axis: the lanes (layer timelines) cropped to the range on top, and beneath them a waterfall like that of an APM trace viewer or browser network panel. The waterfall has one row per step (request, query, queue wait, retry attempt), sorted by start time, showing its duration and indented under the outer interval that brackets it.